**Exact beta string for resumption tokens on the Messages API?**

The value is `resumption-2026-10-08`, and it goes in the `anthropic-beta` header:

```
anthropic-beta: resumption-2026-10-08
```

This header is required for Resumable Messages, the beta feature that lets one assistant turn span several requests. A request that enables the feature carries the header, a user message, and `resumption` of type `enabled`. When a long response stops at `max_tokens`, at the server timeout, or with `pause_turn`, the API can then pause the turn and return a token. On the Claude API, Claude Opus 4.8 and Claude 5 and later models support the feature, and a cloud platform might support fewer models.